**How long does an AES safety audit report take now that Claude is involved?**

About an hour. Anthropic's case study says that with Claude on Google Cloud integrated into its audit processes, the energy company AES can generate in about an hour the audit reports that used to take two weeks to complete. The case study describes this as a 99% reduction in audit time. It adds that the time saved allows AES to conduct more frequent and thorough safety checks across its renewable energy assets, which are expanding.